**Q: I've integrated plenty of REST APIs, but writes to Remote.com seem to depend on fetching a schema first. Does the Remote.com plugin for Claude have anything for that?**

It does: the remote-api-forms skill. That skill builds and validates request bodies for Remote.com's dynamic JSON-Schema form endpoints. According to the skill's own description, those endpoints are "the schema-first mechanism behind most REST writes", so your impression matches how the skill presents the API. Note the word "most": the description does not claim that every write works this way. One occasion for using remote-api-forms is fetching a form schema, which it associates with a GET request on a path beginning with `/v1/countries/`.